**`screenshot` (browser toolset, beta Messages API)**

`screenshot` is the tool in the browser toolset of the Claude Platform's beta Messages API that captures the current browser viewport. Its input type is `BetaBrowserScreenshotInput`, which has an optional `tab_id` parameter. That parameter is a string or null naming the tab to act on, and the active tab is used when it is omitted.

```json
{ "type": "tool_use", "id": "call_4", "name": "screenshot", "toolset_name": "browser", "input": {} }
```